**Q: Total beginner here. I've never wired up a tool for Claude. Can I jump straight into "Tool use with the Messages API" on Claude Academy?**

Start with Claude Platform 101 instead. "Tool use with the Messages API" is meant for people who have written the tool loop by hand at least once. The tool loop is the cycle in which Claude calls a tool you defined, your code runs it, and the result goes back to Claude.

The tool use course skips that first round trip and goes directly to making an existing setup reliable, responsive, and cheaper to run. Once you've taken Claude Platform 101 and have the loop working in your own code, you meet the course's main prerequisite.